A mobile developer named Kofi has a background agent in Claude Code working through a long test run when he realizes the requirements have changed. The agent needs the news soon, but he does not want the tests killed halfway.

Claude Code 2.1.317 changed SendMessage, which carries messages to agents, for exactly this timing. A message to a running background agent now arrives earlier. It can do so because the command that the agent is running moves to the background, without being stopped.

For Kofi, both things hold in 2.1.317: the message about the new requirements gets to the agent sooner than it did in earlier versions, and the test command is left running in the background.